Automated tests of a home-brewing assistant cost a couple of dollars per session. Real brewers, who stir and measure for six minutes between questions, generate bills several times higher on identical prompts.

The likely cause is the lifetime of the default choice the developer made: the plain 5-minute prompt cache on the Claude API. When a pause outlasts it, the stored prefix expires and is written again. Anthropic's 20-issue triage tests measured the effect per session, in USD:

| Schedule | Claude Fable 5.1 | Claude Fable 5.2 |
| --- | --- | --- |
| No pauses | $2.42 | $2.18 |
| 10% of turns paused | $4.50 | $4.16 |
| Every turn paused 6 minutes | $22.89 | $20.36 |

Two settings avoided the climb in those tests: the 1-hour cache, and keep-alive requests that resend the unchanged prefix with `max_tokens: 0` every 4 minutes.